**Worked example: three chart questions about an annual report, on the Claude API**

How detailed can a question about a chart be? The Claude Cookbook recipe on charts, graphs and slide decks (March 3, 2024) tests this with a PDF page of charts from Carvana's 2021 annual report. Its setup is the Anthropic Python SDK, installed with `pip install anthropic`, and the model `claude-sonnet-5-5`:

```python
from anthropic import Anthropic

client = Anthropic()
MODEL_NAME = "claude-sonnet-5-5"

def get_completion(messages):
    response = client.messages.create(model=MODEL_NAME, max_tokens=8192, messages=messages)
    return "".join(block.text for block in response.content if block.type == "text")
```

Each request's `messages` holds one user message containing the PDF and one question. The three questions demand progressively more work.

*Reading a value.* Asked "What was CVNA revenue in 2020?", Claude found the Total Revenue graph and answered $5,587 million.

*Taking a difference across years.* For "How many additional markets has Carvana added since 2014?", Claude read 4 markets in 2014 and 311 in 2021, then subtracted to get 307.

*Dividing one metric by another.* "What was 2016 revenue per retail unit sold?" needs two separate metrics. Claude took $365 million of revenue and 18,761 units, and reported about $19,455 per unit.

The third answer comes with a warning. The recipe notes that sampling that question repeatedly will occasionally produce a wrong final figure, because Claude slips on the arithmetic. The suggested remedy is to give Claude a calculator tool, so that calculations such as revenue divided by units do not rest on the model's own arithmetic.

The same PDF-based approach extends beyond single charts, since Claude can also work with whole slide decks.